**Practice problems: will Claude resize this image?**

Claude counts an image's visual tokens as `⌈width / 28⌉ × ⌈height / 28⌉` and checks the result against the model's budget: 1,568 tokens on the standard resolution tier, 4,784 on the high-resolution tier. The maximum side length is 1,568 px and 2,576 px respectively.

**Problem 1.** A colleague says that a standard-tier model shrinks a 1920×1080 screenshot to 1568×882. Is that right?

*Answer.* No. That size costs 56 × 32 = 1,792 tokens, which is over budget. The real result is 1456×819, at 52 × 30 = 1,560 tokens. Code that assumes 1568×882 misplaces every coordinate noticeably.

**Problem 2.** Which limit usually sets the final size?

*Answer.* The token limit does, for nearly all photos and screenshots. Only elongated images, like panoramas or tall phone screenshots, are governed by side length. Use Anthropic's reference resize implementation in place of scaling to the edge by hand.

**Problem 3.** An A4 sheet scanned at 130 DPI measures 1075×1520. Does a standard-tier model leave it alone?

*Answer.* It does not. Both sides are under 1,568 px, yet 1075 / 28 rounds up to 39 and 1520 / 28 rounds up to 55, giving 2,145 tokens. Claude reduces the scan to 924×1307, which costs 33 × 47 = 1,551 tokens. Forgetting that tokens alone can force a resize causes misaligned coordinates more often than anything else.

**Problem 4.** What changes if the same scan goes to a high-resolution-tier model?

*Answer.* The 2,145 tokens fit inside 4,784 and both sides are below 2,576 px, so no resize takes place. Returned coordinates apply directly to the 1075×1520 original.